**Q: I've built plain webhook receivers before. For Zoom Team Chat I now want slash commands, cards and bot replies all in one app. I assume a full chatbot sample is the right reference, even if it's more complicated. Correct?**

That matches the guidance in the partner-built Zoom plugin from Anthropic's knowledge-work-plugins repository. The sample comparison in its Team Chat skill names the full chatbot sample as the best shape when slash commands, cards and bot responses are needed together. Its listed strength is that it shows the chat lifecycle end to end. You are also right about complexity: the comparison's watch-out for the full chatbot sample is that it has more moving parts than a simple receiver.